**Choosing a model, effort and isolation for a launched agent**

A call that launches a new agent in the TypeScript Agent SDK must carry two strings, `description` and `prompt`. It may also pick a `model` (`"sonnet"`, `"opus"`, `"haiku"` or `"fable"`), an `effort` level (`"low"`, `"medium"`, `"high"`, `"xhigh"` or `"max"`) and an `isolation` value (`"worktree"` or `"remote"`), plus `subagent_type`, `name` and `run_in_background`. Setting `team_name` has no effect, since that field is deprecated. This shape is the `AgentInput` type of the `Agent` tool.

```typescript
const input: AgentInput = {
  description: "Refactor the parser",
  prompt: "Split the parser into smaller modules.",
  model: "fable",
  effort: "xhigh",
  isolation: "worktree"
};
```